A platform engineer, Dmitri, keeps getting the same message from teammates: they want to package a workflow for an agent and ask what the smallest possible starting file looks like. He decides to put a starter in the team wiki.

The Agent Skills format gives him a four-line answer. A skill is a directory containing a `SKILL.md` file, and the minimal version of that file has YAML frontmatter with only the two required fields, enclosed by `---` lines:

```markdown
---
name: skill-name
description: A description of what this skill does and when to use it.
---
```

Each teammate replaces `skill-name` with their own name, which must match the parent directory's name, and rewrites the description to cover both the skill's purpose and when it applies. Their Markdown instructions go below the closing `---`.